A turn that uses Claude server tools can pause repeatedly, and a cap on attempts keeps the continuation loop finite. The container ID begins as `None` and is updated whenever a paused response has a container. Each paused response joins the messages as assistant content. After this Python loop, `response` is either the first unpaused result or, once all five attempts are spent, the last one still marked `pause_turn`.

```python
max_requests = 5
container_id = None
for _ in range(max_requests):
    response = client.messages.create(
        model="claude-opus-5-6",
        max_tokens=4096,
        messages=messages,
        tools=tools,
        container=container_id,
    )
    if response.stop_reason != "pause_turn":
        break
    messages.append({"role": "assistant", "content": response.content})
    if response.container:
        container_id = response.container.id
```